**The access token and refresh token count as standard `.env` keys for a Zoom Team Chat app, same as the client ID, right?**

They don't, according to the partner-built Zoom plugin in Anthropic's knowledge-work-plugins repository. Its Team Chat environment variable reference lists these two under a separate heading, as runtime-only values:

```
ZOOM_ACCESS_TOKEN
ZOOM_REFRESH_TOKEN
```

The standard `.env` keys form a different list of six: `ZOOM_CLIENT_ID`, `ZOOM_CLIENT_SECRET`, `ZOOM_REDIRECT_URI`, `ZOOM_BOT_JID`, `ZOOM_SECRET_TOKEN` and `ZOOM_VERIFICATION_TOKEN`. Two of those six also have "token" in the name, but they are used for verification: one for event and webhook signatures, the other for the legacy path.